Devon is about to try out a room booking MCP server with whatever placeholder values come to mind. The server has a lookup tool, `find_available_rooms`, and a tool that changes data, `book_room`, and it currently points at the office's live calendar.

A better test in the MCP Inspector starts from a real request. Devon picks something staff would ask, such as a room for six people at 10 a.m., and sends the inputs Claude would choose for it: a date, hour 10 and six people. Then he reads the result and asks whether it gives Claude what it needs to answer the person, for instance the room's name and number of seats.

Before calling `book_room`, or any tool that changes data, he points the server at test data. If the server reads a test API's URL from an environment variable, he passes it with `-e`.